**Briefing: The plugin-structure Skill as a Specimen of Its Own Format**

**What it is.** The plugin-structure skill, at version 0.1.0, ships in the plugin-dev plugin within Anthropic's anthropics/claude-plugins-official repository. It explains that Claude Code plugins use a standardized directory structure with automatic component discovery. Its key concepts are a conventional layout, configuration through the manifest `.claude-plugin/plugin.json`, organization into commands, agents, skills and hooks, portable paths through the `${CLAUDE_PLUGIN_ROOT}` environment variable, and explicit versus auto-discovered loading.

**The format it teaches.** A plugin's skills each occupy their own subdirectory of `skills/`, and every `SKILL.md` in those subdirectories loads automatically. The file has this shape:

```markdown
---
name: Skill Name
description: When to use this skill
version: 1.0.0
---

Skill instructions and guidance...
```

Supporting scripts, references, examples or assets can sit in further subdirectories.

**How it follows that format.** The skill's own file is at `plugins/plugin-dev/skills/plugin-structure/SKILL.md`, and its frontmatter uses the same three fields, with `name: plugin-structure` and `version: 0.1.0`.

**Role of the description.** According to the skill, Claude Code autonomously activates skills when task context matches the description. The description of plugin-structure lists requests such as "create a plugin", "scaffold a plugin", "set up plugin.json", "use ${CLAUDE_PLUGIN_ROOT}", "add commands/agents/skills/hooks" and "configure auto-discovery". It also covers users who need guidance on directory layout, manifest configuration, component organization, file naming conventions or Claude Code plugin architecture best practices.